**The Claude API skill's security command in Claude Code**

Claude Code ships with the Claude API skill, and one command in that skill, `managed-agents-secure`, audits an agent built on Claude Managed Agents (beta). It looks at the agent itself, the environments it runs in, and the vaults that hold its credentials, and measures them against Anthropic's guide to securing a Managed Agents deployment. Update Claude Code first, and set up the `ant` CLI for the workspace the agent belongs to. Then enter:

```text
/claude-api managed-agents-secure
```